A podcast network halts an overnight job that summarizes episode transcripts with Claude. The cleanup script assumes a stopped job yields nothing and queues every transcript again from scratch.

That assumption can throw away finished work. On the Message Batches API, which processes groups of Messages requests asynchronously, a canceled batch might contain partial results for requests processed before the cancellation. After its `processing_status` reaches `ended`, the script can stream the results and keep what succeeded. Requests that were never sent to the model carry the result type `canceled` and are not billed. With the Python SDK:

```python
import anthropic

client = anthropic.Anthropic()

for result in client.messages.batches.results("msgbatch_01HkcTjaV5uDC8jWR4ZsDV8d"):
    if result.result.type == "succeeded":
        print(f"Keep {result.custom_id}")
```

The `custom_id`, the identifier given to each request at creation, tells the script which transcripts already have summaries.